Thandiwe leads a platform team and wants to read a migration plan before any files change. Her idea is one big automated job that drafts the plan, stops to ask her "go ahead?", and then carries out the edits.

A Claude Code dynamic workflow, a script that orchestrates many subagents in the background, suits the large migration, but it accepts no user input in the middle of a run. A run pauses by itself for only two reasons: an agent's permission prompt, and a usage-limit wait. The script can't stop to collect her approval of a stage.

She gets the checkpoint by making each stage its own workflow. First she asks Claude to use a workflow to draft the plan. When that run ends, she reviews the result. After she signs off, she asks for a second workflow that performs the migration.